Picture a weather question sent with a `get_weather` tool attached. A first API request goes out, and its response calls the tool. The Anthropic Python SDK can run `get_weather` itself and deliver the result to the model in the next iteration, which is another API request. That one-request-per-iteration behavior comes from looping over the tool runner, built with the beta method `client.beta.messages.tool_runner`.

```python
# client is Anthropic(); get_weather is decorated with @beta_tool
runner = client.beta.messages.tool_runner(
    max_tokens=1024,
    model="claude-opus-5-6",
    tools=[get_weather],
    messages=[{"role": "user", "content": "How warm is it in SF?"}],
)
for message in runner:  # one API request each time
    print(message)
```